Same request, same returned block, same way of continuing from a summary, same treatment of errors and missing summaries: none of these change when a Claude API application stops waiting for its compaction response. What does change is timing. The summary request overlaps with ongoing turns, and replacing messages with the summary is deferred until the block has been received. Those two timing changes to the ordinary compaction loop make up background compaction, a Claude Platform beta available on select models.